**Five misconceptions about transparency log signing keys**

The transparency log (beta) records Access Transparency events, and its checkpoints are signed statements that commit to every entry. These beliefs about its keys are wrong.

**"ML-DSA-65 replaces ECDSA in February 2027."** It is an addition. Anthropic's published key fingerprints table shows `1dff5fe4` (`ecdsa_p256_sha256`, in service since 2026-08-17) as the current signing key, with `acf4766b` (`ml_dsa_65`) signing next to it from 2027-02-05. Checkpoints served from that date have both signatures, and earlier ones have just the ECDSA signature.

**"Everyone has to change something by February 5, 2027."** Users of Anthropic's `axt-verify` tool do not. A verifier you maintain yourself does: before that date it must handle checkpoints with more than one signature line.

**"A verifier that supports ML-DSA-65 should demand that signature from the first day."** It should require the signature on top of the ECDSA one, but with an allowance: before February 12, 2027, a checkpoint without the ML-DSA-65 signature is still to be accepted.

**"`axt-verify` downloads new keys as needed."** It never takes a key from the API, because every release ships with its keys built in. Against a key it lacks, a release fails with exit status `1` and keeps failing until the matching release is run. So a replacement of the ECDSA key does require an upgrade, on the switch date, when Anthropic publishes the release that has the new key.

**"Once retired, a key disappears from the published table."** Retired keys remain in the table, along with their service dates.